**Two destinations, two different permissions for the same edit**

Consider two telemetry destinations on Claude Platform on AWS whose workspace coverage must change. The first has its **Workspaces** option set to **Selected**, and the second uses an **All except** list. For the first, a principal adds or removes a workspace under `AddTelemetryDestinationWorkspace` or `RemoveTelemetryDestinationWorkspace`. Those two IAM actions do not apply to the second destination, whose list is changed under `UpdateAccountTelemetryDestination`.